The WorkOS connector lets Claude query the data in a user's WorkOS workspace. Its Claude marketplace listing names organizations, users and memberships, SSO (single sign-on) connections, and Directory Sync directories and users. It also names roles, permissions and groups, which it groups under RBAC (role-based access control), along with audit logs and events, AuthKit applications, domains and webhooks. The list ends with "and more," so it is not exhaustive.